An operations manager at an architecture practice wants a morning summary of the asks for new outside-tool hookups. The developer building it in Rust needs one call for the queue and another to open a single entry.

Connector requests in the Anthropic Rust SDK supply both, on the beta resource `client.beta().organization().connector_requests()`. The queue comes from `list(ConnectorRequestListParams)`, which sends `GET /v1/organizations/connector_requests` and returns `Page<BetaConnectorRequest>`. A single entry comes from `retrieve(ConnectorRequestRetrieveParams)`, which sends `GET /v1/organizations/connector_requests/{directory_connector_id}` and returns `BetaConnectorRequest`. The identifier deserves attention: connector requests are addressed by `directory_connector_id`, whereas the `connectors()` resource uses `connector_id` in its paths.

```rust
// params: ConnectorRequestListParams
// returns Page<BetaConnectorRequest>
client.beta().organization().connector_requests().list(params).await
```